**My chat app lets people go back and fix a typo in something they sent earlier. Any gotchas with Claude's thinking blocks?**

Yes, on models with preserved thinking. In the Claude API, editing an earlier message invalidates the thinking blocks that follow the edit. Editing the system prompt or the tools does the same. A request that sends those invalidated blocks back can get a 400 error, so a typo fix near the start of a long chat can cause a failed request as well as lost cache hits.

When the goal is to change instructions or tools partway through, append a message carrying the change and leave the system prompt, the tools and the earlier messages as they were. That approach avoids the error.